**Decision Guide: Do You Need Matter Workspaces in the regulatory-legal Plugin?**

The matter-workspace skill in Anthropic's claude-for-legal repository manages workspaces that each hold one client's or engagement's context apart from the rest. Whether you need it in the regulatory-legal plugin depends on how you practise.

*You are in-house with one client.* You do not need it. Matter workspaces are off by default because in-house users run at practice level only, from the plugin's practice-level profile, CLAUDE.md. If you run `/regulatory-legal:matter-workspace` anyway, the skill has Claude read that CLAUDE.md first. When `Enabled` under `## Matter workspaces` shows `✗`, the skill does not run, and Claude is told to explain the disabled state instead of raising an error, since that state is the expected one for in-house users.

*You are in private practice.* Solo, small-firm and large-firm practitioners who serve multiple clients are the intended users. For them the skill acts as what it calls a thin file-management layer, meant to keep one matter's context from leaking into another. Workspaces turn on during the cold-start interview, the plugin's first-run setup, for private-practice users.

*You were set up as in-house but actually work across several clients.* The skill suggests re-running setup and selecting a private-practice setting:

```
/regulatory-legal:cold-start-interview --redo
```

Editing `## Matter workspaces` in the practice-level CLAUDE.md also turns workspaces on.

*A substantive skill needs to know its matter.* This is the other stated use: matter-workspace is meant for cases where another skill has to know which matter it is working in.